A finished summary shortens a conversation once the client rebuilds its history around it. On the next Claude API request, the client removes the summarized messages, no more and no fewer than were submitted for summarizing, and leads with the returned `compaction` block. Turns added in the meantime are sent as they are, `thinking` blocks included, and they still pass verification. In on-demand compaction (beta `compact-2026-09-04`) the request that performs this swap is said to adopt the block.